**Briefing: the Vaadin plugin in the Claude marketplace**

Vaadin is a plugin listed in the Claude plugin marketplace, at claude.com/marketplace/plugins/vaadin. Its purpose is building Vaadin applications, and its listing describes what it offers in three groups: reference tools, skills, and an automatic check.

*Reference tools.* The plugin provides lookups into current Vaadin documentation and lookups into the Java API. It also searches Vaadin Directory for add-ons. These three tools bring information into the work on an application: what the documentation currently says, what the Java API offers, and which add-ons can be found.

*Skills.* Each skill in the plugin covers one kind of task. Among the ones the listing names are project setup, Aura theming, visual design, form layouts, and browserless UI tests, meaning tests of the user interface that do not use a browser. Together they reach from the start of a project through its appearance and its forms to its tests.

*Automatic check.* The listing states that the plugin "Checks theme usage automatically after styling edits." The trigger is a styling edit, and the thing examined is how the theme is used. This check sits close to two of the skills, Aura theming and visual design, since both concern how an application looks. The difference is that the listing describes those two as skills and describes the theme check as something that happens automatically once styling has been edited.